`server-side-fallback-2026-07-01` is a beta flag for server-side refusal fallbacks, in which the Claude API re-runs a policy-declined request on another model within the same call. The Python SDK pairs it with `fallbacks` on the beta client:

```python
response = client.beta.messages.create(
    model="claude-fable-5-2",
    max_tokens=16000,
    betas=["server-side-fallback-2026-07-01"],
    fallbacks=[{"model": "claude-opus-4-8"}],
    messages=[{"role": "user", "content": "..."}],
)
```

This array form also accepts `server-side-fallback-2026-06-01`, and any other `server-side-fallback-*` value returns a 400. The parameter is rejected by the Batches API, unavailable on Amazon Bedrock, Vertex AI and Microsoft Foundry, and not listed for Claude Platform on AWS.